A backend developer prints a streamed reply piece by piece and wonders how anyone checks that the pieces, once assembled, equal the reply she would have received in one go. In the Anthropic SDK for PHP (GitHub repository anthropics/anthropic-sdk-php), the code that does the assembling is called the streaming accumulator. It folds a stream of `message_*` and `content_block_*` events into the same message that the non-streaming endpoint returns.

The checks for it live in the repository's `fixtures/` directory, whose README is titled "Shared accumulator snapshot fixtures". They are table-test cases: each one pairs a captured streaming response with the message expected from it. She can open `fixtures/`, choose a case under `ga/` or `beta/`, and read the recorded events next to the expected result.